The "Break map" is a table in `PLAN.md` that Claude fills in during the baseline step of Anthropic's single-agent-loop-kit skill. For each of eight breaks besides dropped handoffs, it holds the tasks that would notice the break, or "none". The eight are lost rule, shortcut, wrong pick, unwanted write, lost thread, unhappy path, cost creep and route drift. Only rows that apply need a task. A gap should not be closed by grading the path (which agent or tool ran), since that breaks at the next change.